**A newly uploaded plugin can't be added to a Claude Tag Bundle**

If adding a plugin to a Bundle fails with status `400` just after the upload, wait for the plugin's content scan to finish and try again. The same failure occurs whenever an added entry in `plugin_ids` doesn't name a plugin that your organization is able to add. The response lists the IDs concerned in `error.details.plugin_ids`, and each should be compared with the conditions for adding plugins. The Claude Tag API (beta, and only for Claude Enterprise organizations) labels this error `plugin_not_available`.